**Which features in Legora's product actually run on Claude?**

Anthropic's customer story lists three ways Legora has integrated Claude across its legal technology stack. First, there are assistant tools, which help lawyers quickly find relevant information and draft documents. Second, Legora has tabular review capabilities, used for analyzing structured legal data. Third, it offers agentic workflows that adapt to different practice areas and case types. The story describes the combination as a comprehensive AI system that adapts to how lawyers actually work. Legora builds these tools for law firms and in-house legal teams.